Aiko's recipe site calls Claude through AWS Bedrock without trouble on her laptop, where Node.js picks up her AWS keys from a shared file. She now wants to move the same code to Vercel Edge Runtime and realises that the automatic lookup of AWS keys she relied on is not there.

Vercel Edge Runtime is a supported runtime for the Anthropic SDK for AWS Bedrock (`@anthropic-ai/bedrock-sdk`), but it is a non-Node environment where the default AWS credential provider chain isn't available. For such environments, the `AnthropicBedrock` client accepts a custom credential resolver through its `providerChainResolver` option. Aiko supplies the credentials herself in JavaScript:

```js
import { AnthropicBedrock } from '@anthropic-ai/bedrock-sdk';

const customCredentialProvider = async () => {
  return {
    accessKeyId: 'your-aws-access-key-id',
    secretAccessKey: 'your-aws-secret-access-key',
  };
};

const client = new AnthropicBedrock({
  awsRegion: 'us-east-1',
  providerChainResolver: async () => {
    return customCredentialProvider;
  },
});
```

With temporary credentials she would also return the optional `sessionToken`.